A freelance web developer set `CLAUDE_CODE_ENABLE_TELEMETRY=1` last week and sees metrics in his collector, yet the screen that should show request timelines stays empty.

He is missing the switches for Claude Code's beta tracing, which exports OpenTelemetry spans (timed records of operations). Span tracing needs a second variable, `CLAUDE_CODE_ENHANCED_TELEMETRY_BETA=1`, alongside the first; the name `ENABLE_ENHANCED_TELEMETRY_BETA` is also accepted. He then picks a destination with `OTEL_TRACES_EXPORTER`.

```bash
export CLAUDE_CODE_ENABLE_TELEMETRY=1
export CLAUDE_CODE_ENHANCED_TELEMETRY_BETA=1
export OTEL_TRACES_EXPORTER=otlp
export OTEL_EXPORTER_OTLP_PROTOCOL=grpc
export OTEL_EXPORTER_OTLP_ENDPOINT=http://localhost:4317
claude
```

`OTEL_TRACES_EXPORTER` accepts a comma-separated list of exporter types, so `console,otlp` selects both of those exporters. The value `none` disables trace export.